`/explain-map` is a command in RPG Maker Helper by oasis-b, a read-only plugin in the Claude marketplace that works with RPG Maker MV and MZ projects. It walks through one RPG Maker map at a time, covering that map's exits, its events and what happens where.

```
/explain-map
```